Interrupt-driven work is unpredictable, so people in on-call or support roles should be planned at 50-60% utilization. Managers lose time to meetings, 1:1s and management overhead, which puts their target at 60-70%. These two ranges are set by the `/capacity-plan` skill in the Operations plugin that Anthropic publishes in its knowledge-work-plugins repository on GitHub.